A team running a hotel-booking assistant keeps its test agents in one Claude Platform workspace and its live agents in another. One developer has been logging out and back in with the `ant` CLI every time he needs to look at the other set.

The repeated logins come from how tokens are scoped. A token from an interactive `ant auth login` is bound to one organization and at most one workspace, and the Claude API shows only the resources that belong to that workspace. A single login therefore can't cover both sets of agents.

The fit is one named profile per workspace, a profile being a saved login with its own settings and tokens:

```sh
ant auth login --profile test
ant auth login --profile live
```

Each login opens an organization and workspace picker in the browser. Afterwards he switches with `ant profile activate test` or `ant profile activate live`.